# Sandbox mask files in Claude Code

A mask file is an empty placeholder, 0 bytes long and read-only, that sits at a path where the Claude Code sandbox denies writes. Claude Code reports leftover ones on Linux and WSL2, when sandboxing is enabled and filesystem isolation is on.

Two situations leave a mask file behind. The session was killed, or it exited while a sandboxed command was still running. In both cases the placeholder stays on disk after the session is gone.

An empty file can cause real trouble when it occupies the place of a settings file such as `.claude/settings.local.json`. Choosing "Yes, and don't ask again" then fails to save. Restarting Claude Code does not cure the problem, because the sandbox binds the file read-only again at each start.

Both `claude doctor` and `/status` list these files. In `claude doctor`, the first line of the warning looks like this:

```text
- Sandbox mask files left behind at write-deny paths: /home/you/project/.claude/settings.local.json
```

How Claude Code reports the files has changed across versions:

| Claude Code version | What you see |
| :- | :- |
| v2.1.309 and later | `Sandbox mask files left behind at write-deny paths` |
| v2.1.257 and later, before v2.1.309 | `Stale sandbox mask files left by a killed session` |
| Before v2.1.257 | `claude doctor` didn't flag the files |

The silence of the oldest versions did not mean a clean directory: a killed session left the same placeholders there too.

The fix is `rm <path>` in your shell, but only after quitting every Claude Code session that can write to that location and waiting for any command they left running to finish. A placeholder still in use by a sandbox is part of its write protection.